**So I heard the Claude Security GitHub Action can run our test suite when it checks a fix, which sounds great, but our tests need packages installed. Where does that happen?**

Install them in an earlier workflow step. Agents that check a fix may run your tests in a sandbox where downloads and services fail and the home folder is hidden. Give the install step the condition that the action's documentation lists under External branches, and change no tracked file in it.

With Anthropic's sample workflow of two jobs, only the second job runs tests. In that case the install step uses this condition:

```yaml
        if: (github.event.pull_request.head.repo.full_name == github.repository || !github.event.pull_request) && github.job != 'claude-security'
```